Promptable offerings don't have to turn away end customers who fall outside Enterprise Frontier Safeguards (EFS) eligibility. EFS through a promptable offering is reserved for eligible end customers, meaning eligible customers of the business that runs the offering. The business may keep serving its other end customers on different terms: standard data retention and human review apply to them instead of EFS.